# Which role sees what in Ask Claude: a guide for Claude for Government administrators

Ask Claude is the panel in the Claude for Government admin portal that answers administrators from Anthropic's documentation and from deployment data. How much data it can reach depends on who asks, so match the question to the role.

**A question about one organization suits any administrator of it.** Each question arrives with the asker's role plus the name and saved settings of the open organization. If the answer needs more, Claude reads that organization's:

- members and their access
- seat tiers and their names, and seats
- usage, limits, and credits
- **Readiness** steps

**A question that spans organizations needs a tenant administrator.** In the organization admin view and the tenant view alike, Claude is additionally given the names of the tenant administrator's organizations, the settings saved for the tenant, and other organizations' settings wherever they differ from the tenant's.

For a tenant administrator, Claude can also read:

- the data in the list above for any of their organizations
- usage totals across those organizations, with deactivated ones counted
- summaries of five tenant pages: **Identity and access**, **Seats**, **Billing**, **Readiness**, and **Admins**

The names of billing accounts are part of those summaries.

**Some questions are out of reach for everyone.** No question can direct Claude to another tenant, or to an organization that the person asking doesn't administer. Usage and credit reports are also withheld while the **Organization Analytics connector** setting is both off and locked at the tenant level.